**Locating Excel, PowerPoint and Word add-in usage in Claude spend data**

Usage of the Claude add-ins for Excel, PowerPoint and Word is combined under a single product value, Office Agents, which sits beside values such as Chat, Claude Code and Cowork. That product field appears with the person's email, account UUID, model and model family. Every row covers a specific person and a specific model, and its spend is a total for the whole chosen period. This is the layout of the spend report CSV that Claude Team and Enterprise organizations export from Analytics.